Full user privileges are what a server gets when it runs from an `.mcpb` bundle. No sandbox contains it, and the manifest has no `permissions` block in which to declare limits, so the permission enforcement familiar from mobile app stores is absent. This is how MCPB, a local MCP server shipped together with its runtime, is described by the build-mcpb skill in the anthropics/claude-plugins-official repository.